**Q: I have the ID of one work item in my self-hosted environment. How do I look up just that item?**

Use the Claude API's Get Work Item endpoint, which is in beta:

```
GET /v1/environments/{environment_id}/work/{work_id}
```

It retrieves detailed information about one specific work item, the resource that represents a unit of work in a self-hosted environment. You need two values, and both are strings placed in the URL path. `environment_id` identifies the environment, and `work_id` identifies the item. Authenticate with a Claude API key, because this endpoint rejects the environment key and the work item's `secret`. On Claude Platform on AWS or Claude Models on Google Cloud (Anthropic managed), use that platform's credentials instead.